**Narrowing skill usage to a subset**

Skill usage in a Claude Enterprise organization can be restricted by product, RBAC (role-based access control) group, sharing status, skill name or user. Two values for one dimension match either value, while values for different dimensions must all match. On the Claude API's `GET /v1/organizations/analytics/skills`, called with a `read:analytics` key, these conditions are `dimension:value` entries in a repeated `filter[]` parameter, capped at 100. The dimension names are `product`, `rbac_group_id`, `share_status`, `skill_name` and `user_id`, and any other name produces a 400.

```http
GET /v1/organizations/analytics/skills?date=2026-03-02&filter[]=product:chat&filter[]=product:cowork
```